**Seeing how long deals have sat at a stage**

To spot deals that are not advancing, a sales team needs a list of the deals at a particular stage together with the length of time each has spent there. That data lives in the CRM, and it can be requested from a team channel once the CRM is connected to it. Claude Tag, which is Claude added to the channel as @Claude, runs the query against the connected CRM.